The tres-rollup-rules skill, in the TRES Finance plugin for Claude Code, sets the interval of each proposed rollup rule according to volume. A rollup rule consolidates a group of repetitive sub-transactions into one entry per interval, and the interval is either DAY or MONTH. The skill chooses DAY for high-frequency groups, meaning those with more than about 500 sub-transactions, and MONTH for all other groups.